**Native web search by provider**

Native search in Claude Desktop on 3P (a third-party provider deployment) is supported on Google Cloud and Microsoft Foundry. On Google Cloud, an organization policy turns it off by default, so it has to be allowed there first. Amazon Bedrock has no native search, which means admins add a search provider, and that provider's host must be reachable through the firewall and proxy. Before rollout, test web search on each operating system and on each network users work from, such as the office and home.